`messages` starts with a single entry in the Python batching loop for Claude Fable 5.1: the user's request. The batching nudge, a sentence asking the model to request independent tool calls together, is absent from this first request. It enters the history after the first set of tool results, as a turn-scoped system message (`role: "system"`, `clear_at: "next_user_message"`; beta header `mid-conversation-system-clear-at-2026-08-21`).

```python
from anthropic.types.beta import BetaMessageParam

messages: list[BetaMessageParam] = [
    {"role": "user", "content": "Summarize pyproject.toml and README.md."}
]
```